**A call counter that never trips**

To stay out of trouble, the developer of a code-review bot built a counter that holds the bot to a fixed number of Claude API calls each minute. It worked for months. Then a team began submitting enormous refactoring diffs, and HTTP 429 errors (`rate_limit_error`) appeared while the counter sat far below its ceiling.

The counter tracks only one of three per-minute limits. Alongside requests per minute (RPM), the Claude API limits input tokens per minute (ITPM) and output tokens per minute (OTPM), and exceeding any of them causes a 429. Huge diffs count toward ITPM, and lengthy reviews count toward OTPM.

The bot's pacing should therefore account for token volume in both directions. The `anthropic-ratelimit-*-limit` response headers give the limits, the `anthropic-ratelimit-*-remaining` headers give the remaining quota, and `retry-after` gives the seconds to wait.